**Getting a finished design out of Claude Design**

To keep a copy of a generated design or continue it elsewhere, a team has three kinds of route. One is an export, with four targets to choose from: an HTML bundle, PPTX, PDF, or Google Slides. Another is passing the work to Claude Code. The third is sending the design on to a partner tool. Claude Design supports all three.